**Q: We spin up a new Slack channel for every incident, and attaching our Claude Tag bundle by hand each time is getting old. Can this be automated?**

Use a channel rule. In Claude Tag, a channel rule attaches a bundle to every Slack channel whose name matches a pattern, so you don't do it channel by channel. If your incident channel names start with `inc-`, add a rule for `inc-*` with your incident-response bundle. Claude then joins each new public incident channel and has that bundle's access there.

Check your role first. Adding a bundle to a pattern, removing one, or editing the patterns themselves requires an Owner of your Claude organization. Keep elevated credentials out of broad patterns, since anyone who can rename a channel can move it into one.